`root-cause-capa`, a skill in Anthropic's Claude for Manufacturing plugin, consumes nonconformance reports written by the ncr-writeup skill and depends on the `is_subjective` flag they carry. ncr-writeup sets `is_subjective: true` on findings recorded as observed, with no measurable requirement cited. `root-cause-capa` needs that flag before it tries anything, because it cannot run a computed pattern check against a characteristic that was never measured, and it should be told so rather than left to discover it.